**Exercises with answers: what Claude API citations can point to**

These exercises concern the citations feature of the Claude Messages API, in which Claude supports its claims with references to passages in `document` blocks. All active models support the feature, including `claude-opus-5-6`.

**Exercise 1.** A document block holds a recipe in `source`, the dish's name in `title` and the chef's biography in `context`. A user asks where the chef trained. Can the answer cite the biography?

*Answer.* No. The model receives `title` and `context`, but citations draw only on text within `source`. The biography has to be part of the `source` content to be citable.

**Exercise 2.** You want to attach an author, a revision date and a list of tags to a document without making them citable. Which field fits?

*Answer.* Use `context`, either as text or as stringified JSON. The `title` field is limited in length. Both fields are optional.

**Exercise 3.** The first user message has documents A and B, and a later user message in the same request has C and D. Which document has index 3?

*Answer.* Document D. Numbering starts at 0 and continues across all messages without restarting.

**Exercise 4.** Translate these ranges: PDF pages 1 to 2, content blocks 0 to 2, characters 0 to 5.

*Answer.* Every end value is exclusive. Pages are 1-indexed, so the first range is only the first page. Content block indices are 0-indexed into the `content` list of a custom content document, so the second range is the first two blocks. Character indices, used for plain text, are 0-indexed, so the third range is the first five characters.